**Create the user profile before dedicating a workspace**

Dedicating a workspace to a single customer starts with that customer's user profile when your platform offers Enterprise Frontier Safeguards (EFS). The API can create the profile whenever the Claude Console shows no **Add user profile** control. Order matters because one checkbox depends on at least one profile existing: **Use this workspace exclusively for one of your customers**. Should it remain absent once a profile exists, the Anthropic account team is the next contact.